**Q: I'm writing a validator for stored Claude conversations before replaying them to the beta Messages endpoint. What shape does a web search result block have?**

The block has `type: "web_search_tool_result"`, a `tool_use_id` matching `^srvtoolu_[a-zA-Z0-9_]+$`, and a `content` field that your validator must accept in two forms. One form is an error object. The other is an array of `web_search_result` items, each with the strings `encrypted_content`, `title` and `url`, plus an optional `page_age` that may be a string or null.

```json
{
  "type": "web_search_tool_result",
  "tool_use_id": "srvtoolu_abc123",
  "content": [
    {
      "type": "web_search_result",
      "encrypted_content": "<encrypted string>",
      "title": "Example page",
      "url": "https://example.com"
    }
  ]
}
```

An item without `page_age`, like the one above, is valid.